**Questions about file formats in Claude Managed Agents**

Claude Managed Agents is in beta and uses the `managed-agents-2026-04-01` header. Mounting means adding an uploaded file to a session's `resources` array so that it appears in the agent's sandbox. The upload goes through the Files API, except on Amazon Bedrock, where sessions get files without it.

*Do I have to convert my files to text or some approved format first?*

No. The agent can work with any file type. That includes documents (`.txt`, `.md`), data files (`.csv`, `.json`, `.xml`, `.yaml`), source code (`.py`, `.js`, `.ts`, `.go`, `.rs`, and others), archives and binary files.

*My dataset arrives as a `.zip`. Must I unpack it before uploading?*

You can mount the archive itself. The agent is able to extract `.zip` and `.tar.gz` files using bash once they are in the sandbox.

*What happens with a file that is not human-readable, such as a compiled program?*

It mounts like any other file. The agent can process binary files when it has appropriate tools for them.

*I mounted `report.md` without choosing a location. Where did it go?*

The location field, `mount_path`, is optional. When the resource entry omits it, the sandbox path is `/mnt/session/uploads/<file_id>`. This Python SDK entry is an example:

```python
{"type": "file", "file_id": "file_abc123"}
```

Give the uploaded file a descriptive name so that the agent can tell what it is.

*Is there a cap on how many files I mount?*

Each session supports a maximum of 500 files.